A coding bootcamp instructor is preparing a lesson on sign-up and sign-in code and wants a compact example whose parts she can list on a whiteboard.

One appears in Anthropic's guide "Scaling agentic coding across your organization". Its test-driven development example shows a sample `auth_system.py` as Claude Code's response to a request to pass existing tests. The central class, `AuthSystem`, has the methods `register`, `login`, `generate_access_token`, `generate_refresh_token`, `verify_token`, `request_password_reset` and `reset_password`. A `User` class holds `id`, `email` and `password_hash`. Two exceptions separate the kinds of failure:

```python
class AuthenticationError(Exception):
    """Raised when authentication fails"""
    pass

class ValidationError(Exception):
    """Raised when input validation fails"""
    pass
```

In the sample, a wrong password at login raises `AuthenticationError`, while a malformed email at registration raises `ValidationError`. The example's test file imports all four names from `auth_system`.